**Is there a magic folder for an agent's deliverables?**

*My Claude Managed Agents session builds a sales summary. Where should I tell it to save the thing so my backend can fetch it later?*

Have it save to `/mnt/session/outputs/`. That directory is how a session returns results to the host, meaning your application. The Files API automatically captures anything the agent writes there, and afterwards you can list those files and download them. An instruction such as "save the summary as `/mnt/session/outputs/summary.md`" does the job, provided the agent has the `write` or `bash` tool enabled.

One exception matters: a self-hosted sandbox, where tools execute in a container on your own infrastructure, has no `/mnt/session/outputs/` directory. The automatic capture route isn't available there, and you collect the files yourself.